**Setting `account_status` to `suspended` with curl**

`account_status` is a field inside `external_user_details`, the details that a platform states about the entity behind a Claude API user profile. Sending it with the value `"suspended"` to the Update User Profile endpoint marks the profile's account as suspended and leaves unsent fields as they are. `external_user_details` is not accepted under the legacy `user-profiles-2026-03-24` and `user-profiles-2026-08-18` beta headers.

```bash
curl https://api.anthropic.com/v1/user_profiles/$USER_PROFILE_ID \
    -H 'Content-Type: application/json' \
    -H 'anthropic-version: 2026-10-21' \
    -H "Authorization: Bearer $ANTHROPIC_API_KEY" \
    -d '{
          "external_user_details": {
            "account_status": "suspended"
          }
        }'
```